Trimming a few tool schemas might be possible in a Claude API application and still not be worth doing. If the most it could save is a sliver of the bill, or less than the paid model runs and engineering work required to confirm the gain, the review skips it. That outcome is normal, as most cost levers fail to qualify on a particular workload. Only the ones that clear this bar earn an eval cycle, the test pass that validates a change.